**What Jus AI by Jus Mundi (Light Mode) provides and what Jus Mundi claims for it**

The Claude marketplace listing for Jus AI by Jus Mundi (Light Mode) holds two kinds of information. One is the inventory of tools that it provides. The other is a set of claims that Jus Mundi makes about its platform. The table sorts several of them.

| Topic | What the listing says | Kind of statement |
|---|---|---|
| Tools | One tool is provided, `legal_research` | Inventory |
| Focus | Jus Mundi is the only platform purpose-built for international arbitration | Jus Mundi's claim |
| Precedents | Users find the right precedents faster | Jus Mundi's claim |
| Strategy | Users build stronger legal strategies | Jus Mundi's claim |
| Research time | Research drops from hours to minutes | Jus Mundi's claim |
| Accuracy | The accuracy that legal practice demands is not sacrificed | Jus Mundi's claim |

The inventory has a single entry: under its "Tools" heading the listing shows `legal_research` and nothing else.

Two of the claims concern time. Jus Mundi says that the right precedents are found faster, and it puts the overall change in research time as a move from hours to minutes. It attaches an assurance to the second of these, namely that the gain in speed comes "without sacrificing the accuracy your practice demands". The remaining claims concern the platform's specialty and its effect on a user's work. Jus Mundi presents itself as the only platform purpose-built for international arbitration and says that it helps users build stronger legal strategies.